The "Email updates from Anthropic" setting, which controls Anthropic's emails to members about new Claude features, tips, and occasional offers, can be changed by Owners and Primary Owners of Claude Enterprise plans. Members who hold a custom role that includes Owner access can change it too. Availability is not universal: some Enterprise organizations do not have the setting. An Owner who doesn't see it should contact Support.